# Design note: an MCP proxy server in front of a third-party API

**Context.** Our Model Context Protocol (MCP) server is a proxy: it sits between MCP clients and a third-party API, and it uses a static client ID. The design follows the MCP authorization specification, version 2026-07-28.

**Threat.** MCP servers that act as intermediaries to third-party APIs are exposed to the confused deputy problem. Attackers exploit the intermediary and, using stolen authorization codes, obtain access tokens without the user's consent.

**Decision 1: consent for every dynamically registered client.** A proxy server with a static client ID MUST obtain user consent for each dynamically registered client before it forwards to the third-party authorization server. Consent given for one client does not cover another. The third-party authorization server may require additional consent, so a user can be asked twice, and the proxy's own consent step still comes first.

**Decision 2: validate, then process.** The server MUST validate the access token before processing a request, confirming that the token was issued specifically for this MCP server. It MUST also take all necessary steps to ensure that no data is returned to unauthorized parties.

**Decision 3: two tokens, kept apart.** When it calls the upstream API, the server may act as an OAuth client to that API. The access token used there is a separate one, issued by the upstream authorization server.

**Rejected alternative.** Forwarding the MCP client's token to the third-party API, known as token passthrough, was ruled out. An MCP server MUST NOT pass through the token that it received from the MCP client.